Daniel administers claude.ai for an engineering consultancy. A colleague's instructions tell him to tick a box so that a token stays on the company's own proxy, but his custom connector form has no such box.

He is looking for **Use secret references from your self-hosted agent proxy**. That checkbox is required to save a secret reference, a credential that holds only `secret:<id>` while the self-hosted Agent Proxy keeps the value. The form shows it under these conditions:

* He has permission to manage the whole organization, which is wider than the permission that saving a reference needs.
* He is adding a credential to a Claude Tag bundle, or replacing a bundle credential's secret.
* One of the organization's self-hosted environments has an Agent Proxy key that isn't revoked or expired.

Daniel goes through the three conditions in turn to find which one he doesn't meet.